Deal size, stage and close date are recorded in CRM fields, but more informal thinking and notes about a deal sit elsewhere, in places like email and Slack. An analysis drawn from the CRM alone works mainly from that structured side. A salesperson who wants the unstructured material considered as well can connect those additional tools to Claude, which then combines both types of intelligence when helping prepare for a sales conversation.